Ravi flipped the switch for two workspaces in Claude Console after his company was approved for advanced security work. One group of analysts has the new access and the other doesn't, although both switches are on.

In the Cyber Verification Program (CVP), turning on the Access switch isn't always enough, because a workspace stays inactive until it meets the requirements. As an organization admin, Ravi opens the Programs page, selects the card for his tier, and reads the count of active workspaces. A line such as "1 of 2 workspaces active" confirms that one is still waiting.

Next he looks along that workspace's row in the Workspaces table. Any cell that says "Not set," "Not met," or "Allowed" needs attention: he selects it and follows the fix shown. He then rechecks the count.